Autocomplete offers no help to the Go developer at a parcel-locker company who is hunting for a single call that claims one job and runs it. His diagnostics agent uses Claude Managed Agents with a self-hosted sandbox, where his worker executes the tools after a webhook wakes it.

The Go SDK has no `RunOne` convenience. Claiming and servicing are separate: a poller from `environments.NewWorkPoller` claims work items, and for each `poller.Next()` item the worker's `HandleItem` services it.

```go
worker.HandleItem(ctx, environments.HandleItemOptions{
    WorkID:         item.ID,
    EnvironmentID:  item.EnvironmentID,
    SessionID:      item.Data.ID,
    EnvironmentKey: environmentKey,
    WorkSecret:     item.Secret,
})
```

The work ID comes from `item.ID`, while the session ID comes from `item.Data.ID`. `WorkSecret` must always be passed, or sessions with memory stores fail at claim time. The loop belongs in a goroutine off `context.Background()`, not in the HTTP handler.